# Review: a runbook for launching Claude Code agent teams

A developer submitted launch notes for a Claude Code agent team (an experimental feature, enabled by `CLAUDE_CODE_EXPERIMENTAL_AGENT_TEAMS=1`) whose teammates run in split panes. The lead is the session that spawns them.

> "Allow npm commands with `--allowedTools` on the lead. Teammates inherit that."

This holds only for in-process teammates, which run under the lead's live allow and deny rules and so are covered by `--disallowedTools`, `--tools`, and `--allowedTools`. Claude Code never hands `--allowedTools` to a split-pane teammate, so the npm commands aren't pre-approved in those panes. Start the lead like this:

```bash
claude --settings '{"permissions":{"allow":["Bash(npm *)"]}}'
```

Rules under `permissions.allow` in `--settings` cover the lead and every split-pane teammate for that session.

> "`--disallowedTools` and `--tools` carry over."

Correct, but add the version. A split-pane teammate starts with the lead's command-line deny rules and tool list on Claude Code v2.1.309 or later.

> "Run the lead with `--dangerously-skip-permissions` and spawn the migration teammate in Manual mode."

This can't be done at spawn time, since per-teammate modes aren't settable then. The flag puts the lead in `bypassPermissions` mode, and a new teammate starts in the lead's mode, so the migration teammate would begin in `bypassPermissions` too.

> "With the lead in `dontAsk`, teammates are in `dontAsk`."

Incorrect. A teammate of a `dontAsk` lead starts in Manual mode. For a split-pane teammate whose lead is in Manual or `dontAsk` mode, that behavior needs Claude Code v2.1.317 or later, so the runbook should state that minimum.